"Company context", in the Common Room plugin's call-prep skill, means what the user's company sells and who it sells to (its ICP). The skill loads it only when a step uses fit, ICP or positioning, and skips it for plain lookups. The first place it looks is `Me.company`, which gives the company's name, domains and a summary. If that is empty, Claude looks the company up as an Organization and then searches the web. When neither helps, it asks the user, once per session.